**When a bootstrap response sets a key and the app ignores it**

Not every key sent by a bootstrap server is honored by Claude Desktop on third-party (3P). If the server's response includes a key and the app disregards it, check that key's entry in the configuration reference for the label **MDM only**, where MDM means mobile device management. Keys carrying that label are skipped in a bootstrap response. The fix is to move them to the profile or to the local file.